Zoho CRM is a listing in the Claude marketplace, found at claude.com/marketplace/plugins/zoho-crm. The listing describes it as an "MCP Server for Zoho CRM Workflows" and carries an "Add to Claude" link. According to the listing, enabling MCP lets a user automate Zoho CRM leads, deals and contacts using actions.